No credit balance has to be purchased in advance when Claude is billed through AWS Marketplace under Anthropic's own platform, and none can be, as prepaid credits don't exist there. The customer instead gets a monthly invoice for usage already consumed. Behind it are hourly reports from Anthropic, stated before tax in Claude Consumption Units (CCUs), with tax left to AWS Marketplace. This arrears-only arrangement is the payment model of Claude Platform on AWS.